**`--capacity 1` with the built-in checkout**

`--capacity 1`, the default for a Claude Code self-hosted runner, makes a multi-repository session start in the first repository of its list when the built-in checkout is used. That repository's `.claude/settings.json` takes effect as project settings and its `.mcp.json` loads. The same files in the other repositories don't. This describes sessions outside a project thread, since project threads use neither file from any repository. The runner is the process that executes sessions in a self-hosted environment, a public beta feature on Team and Enterprise plans.